An organization can limit which services carry a machine's Claude Code traffic, for example to the Anthropic API and Amazon Bedrock only. Claude Code checks at three points: when a session starts, when a user logs in, and at the next API contact, which also catches a change of provider partway through a session. A refused user sees a message saying what selected the provider and how to continue. The control is the managed key `allowedProviders`, written like `{"allowedProviders": ["anthropic", "bedrock"]}`. It requires v2.1.285 or later, and leaving it unset, the default, permits every provider.